`JwtSource.fetch_svid` in the Python library py-spiffe retrieves a JWT-SVID (identity token) from Idira Secure Workload Access (SWA) once `SPIFFE_ENDPOINT_SOCKET` is set. Decoding the result shows the claims used in Workload Identity Federation with the Claude API. SWA issues nothing if the script runs in a debug container or host shell that the node group's policy doesn't match.

```python
import base64, json
from spiffe import JwtSource

with JwtSource() as source:
    svid = source.fetch_svid(audience={"https://api.anthropic.com"})
payload = svid.token.split(".")[1]
claims = json.loads(base64.urlsafe_b64decode(payload + "=" * (-len(payload) % 4)))
print("sub:", claims["sub"])
```